**Comparing Four Components of AI CRM by MakeBox**

Four components of the AI CRM by MakeBox plugin for Claude have descriptions that partly overlap. Setting them side by side shows where they differ. CRM here means customer relationship management.

| Component | Stated action | What it covers | Where it applies |
|---|---|---|---|
| `makebox-crm-calendar-sales` | Review | Calendars, appointments, sales opportunities, pipelines | An authorized location |
| `ai-crm-operator` | Assist | Contacts, conversations, scheduling, opportunities, supported workflows | An authorized MakeBox CRM location |
| `ai-crm-overview` | Identify, find, follow | The current account, CRM tools, the user's permissions | The authorized AI CRM by MakeBox location |
| `makebox-crm-api` | Choose, explain | An available tool, unsupported operations | The current MakeBox CRM connection |

**Calendar and sales review versus operator assistance.** Both `makebox-crm-calendar-sales` and `ai-crm-operator` name opportunities, and both touch time management, the first through calendars and appointments and the second through scheduling. They differ in verb and range. The marketplace listing says that `makebox-crm-calendar-sales` reviews its items, and it alone of the two names pipelines. The listing says that `ai-crm-operator` assists, and it alone of the two names contacts, conversations and supported workflows.

**Finding tools versus choosing one.** Tools appear in the descriptions of both `ai-crm-overview` and `makebox-crm-api`. Finding CRM tools is one of three jobs given to `ai-crm-overview`, next to identifying the current account and following the user's permissions. Picking a particular tool that is available in the current MakeBox CRM connection is the job of `makebox-crm-api`, which also explains operations that are unsupported.